**Q: Our liveness probe keeps killing on-demand Claude Code self-hosted runners right after launch because `/healthz` doesn't respond. Are the runners actually broken?**

Possibly not; the probe may just be too impatient. Claude Code 2.1.345 (December 10, 2026) changed on-demand self-hosted runners so that they keep trying to register, and `/healthz` doesn't answer while they do. A silent `/healthz` early on can therefore mean only that registration is still being attempted. The release notes advised giving a liveness probe, the check that decides whether a runner is still alive, two minutes or more. Raise your probe's allowance to at least that and see whether the restarts stop.